**I'm reading through the Clinical Trial Forecast prompts. Surely the copy-editing step can look things up and fill in a missing dose or citation?**

It cannot. The copy-editing prompt (`copyedit_section.md`) of Anthropic's Clinical Trial Forecast skill tells Claude that it has no tools and must not add facts. Everything factual in the input has to survive: every number, trial name, NCT id (the trial's registry identifier), dose, timepoint, table and citation, plus each figure reference, meaning the `![…](figures/…)` lines and their italic captions. Claude is told to remove nothing substantive and to leave every value and every parameter name unchanged.

The editor's freedom lies in the wording. It may cut repetition, hedging, throat-clearing and meta-commentary, and reshaping the prose is required of it.